`mcp_toolset` is a tool entry type that gives a Claude Managed Agents agent the tools of an MCP (Model Context Protocol) server. Its `mcp_server_name` matches the `name` declared in `mcp_servers`. In the `tools` list of the Python SDK's `client.beta.agents.create`, it can appear next to the `agent_toolset_20260401` toolset.

```python
agent = client.beta.agents.create(
    name="MCP Agent",
    model="claude-opus-5-6",
    mcp_servers=[
        {"type": "url", "name": "my-tools", "url": "https://my-mcp-server.example.com/sse"},
    ],
    tools=[
        {
            "type": "agent_toolset_20260401",
            "default_config": {"enabled": True, "permission_policy": {"type": "auto"}},
            "configs": [
                {"name": "web_fetch", "enabled": False},
                {"name": "web_search", "enabled": False},
            ],
        },
        {"type": "mcp_toolset", "mcp_server_name": "my-tools"},
    ],
)
```